Tomás, a freelance marketer, linked his Hotmail address to Claude through the Microsoft 365 connector and asked what discussions happened in Teams about a campaign. That request can't work for him: anything naming SharePoint or Teams, such as finding a Q4 strategic planning document in SharePoint, needs a work or school account. A personal account covers only Outlook and OneDrive. His colleague Lena has a work account and hit a different limit. Claude summarized her email but couldn't draft a reply about a vendor contract or schedule a 30-minute sync with the design team. Those requests change something, so they need write actions, the connector's ability to make changes in Microsoft 365. On a work or school account, administrators control write actions. Lacking them, Lena can still have Claude read and search.